A value such as `fdrl_01SDCCSbTxrXDpWc1phhtcfK` has the form of a Claude API federation rule ID, which starts with `fdrl_`. A federation rule binds an external OIDC identity to Anthropic. To look up the rule behind such an ID, put the string at the end of `/v1/organizations/federation_rules/` in a GET request, authenticated with an `org:admin` OAuth access token rather than an Admin API key. That last path segment is the `federation_rule_id` parameter of the beta Get Federation Rule endpoint.